**We're moving a Claude Managed Agents report job to a self-hosted sandbox. The finished file will still land in the usual outputs folder, right?**

It won't. In a Managed Agents (beta) outcome session, where the agent iterates on an artifact until a grader finds that it meets your rubric, the agent writes its deliverables to `/mnt/session/outputs/`. Self-hosted sandboxes are the exception: they have no such directory.

Before you migrate, look for anything in your job that assumes the path exists. On sandboxes that aren't self-hosted, `/mnt/session/outputs/` is where the report goes, and you fetch it through the Files API with the session's ID as `scope_id` once the session is idle.